`bump-plugin-shas`, a composite action in `anthropics/claude-plugins-community`, clones each stale external marketplace plugin at its new commit SHA before deciding whether to update the pin. Against that cloned content it runs exactly one thing:

```
claude plugin validate
```

No code from the cloned repository is executed. Entries that pass the validation are updated in `marketplace.json`, and entries that fail it are skipped.